**What has to be filled in on a prompt cache marker in C#?**

Nothing is mandatory. For Claude API prompt caching through the C# SDK, the string `"ephemeral"` is supplied automatically as the marker's `Type`, and picking a lifetime is optional. If the lifetime does matter, two values are on offer, five minutes as `Ttl.Ttl5m` and one hour as `Ttl.Ttl1h`. Either one is assigned to the `Ttl` property of the marker class, `CacheControlEphemeral`.

```csharp
System = new List<TextBlockParam> {
    new() {
        Text = longSystemPrompt,
        CacheControl = new CacheControlEphemeral { Ttl = Ttl.Ttl5m },
    },
},
```